**Design note: relaying Claude's text from Amazon Bedrock to a chat frontend**

**Goal.** The chat app should feel responsive and engaging. Its users should submit a message and watch the response appear, not submit and wait. For that reason the design calls Claude on Amazon Bedrock with `converse_stream`, which streams text during generation, and does not hold out for the entire response.

**Components.** Three parts are involved: the chat frontend, our Python server, and Claude on Amazon Bedrock. The server sits in the middle and passes text along.

**Server behavior.** The server makes the call, where `client` is the Bedrock client, `messages` holds the conversation and `model_id` identifies the Claude model:

```python
response = client.converse_stream(messages=messages, modelId=model_id)

for event in response["stream"]:
    if "contentBlockDelta" in event:
        chunk = event["contentBlockDelta"]["delta"]["text"]
        # send chunk to the frontend here
```

An initial response comes back immediately. Its `stream` object, read as `response["stream"]`, is a generator, so the loop receives events as the text is produced. Each event is a small chunk of the overall response. The `if` line selects `contentBlockDelta` events, and the nested `delta` and `text` keys give the generated words.

**Transport.** A notebook experiment would print `chunk` at the commented line. A real application typically sends it to the frontend instead, over WebSockets or over Server-Sent Events.

**Frontend behavior.** The UI updates in real time as chunks arrive and displays the growing response. If the server relays "You can", "host a" and "Postgres" in turn, the user sees the sentence lengthen with each one.